**How to create and fill a call list with the Zoom Auto Dialer API**

These steps use the methods and paths listed in the Auto Dialer reference of the Zoom plugin for Claude (`references/auto-dialer.md` in its rest-api skill). Every path is relative to the base URL `https://api.zoom.us/v2`. The name after each request is its operation ID, the identifier that the reference lists for that method and path. Placeholders in braces stand for real IDs.

1. See which call lists exist with `ListCallLists`.

```
GET https://api.zoom.us/v2/dialer/call-lists
```

2. Create a new list with `CreateCallList`, which is a POST to the same path.

```
POST https://api.zoom.us/v2/dialer/call-lists
```

3. Add prospects, the entries that a call list holds. `CreateProspect` adds one. `CreateProspects` adds them in batch and has its own path ending in `/batch`.

```
POST /dialer/call-lists/{callListId}/prospects
POST /dialer/call-lists/{callListId}/prospects/batch
```

4. Review the contents with `ListAllProspectsInCallList`.

```
GET /dialer/call-lists/{callListId}/prospects
```

5. Change prospects in batch with `UpdateProspects`. This PATCH goes to the prospects path itself, with no `/batch` suffix.

```
PATCH /dialer/call-lists/{callListId}/prospects
```

The reference says to use it for endpoint discovery and inventory. For orchestration patterns, it points to the rest-api skill's `examples/` directory, which should not be treated as the canonical source of path names. Its methods and paths are generated from the official Zoom API Hub `paths` object, and the canonical OpenAPI JSON is at https://developers.zoom.us/api-hub/auto-dialer/methods/endpoints.json.